A museum app uses Claude for two jobs: assigning each exhibit one gallery category from a fixed list, and writing a caption for visitors. The developer compares both outputs to saved answers by exact string match. Categories grade sensibly, while perfectly good captions fail.

For each input, an eval of a Claude app has to turn the output into a score or a pass/fail, and the grading method should match the output's shape. The deciding question is whether the output space is constrained or open-ended.

The category is constrained, a label from a closed set, so a programmatic check such as exact match measures the answer itself. The caption is free-form prose with many valid phrasings, where such a check is brittle. It calls for a judge, for example one that blindly compares two candidate captions and picks the better.